**The 5-point attribution scale in the clinical-trial-protocol skill**

The clinical-trial-protocol skill in Anthropic's healthcare plugin rates an adverse event's relationship to the study intervention on five levels. Not Related means clearly explained by other causes. Unlikely means doubtfully related, with alternatives more likely. Possible means a reasonable temporal relationship exists but other factors are possible. Probable means likely related, with alternatives less likely. Definite means a clear temporal relationship, a known pattern and no other explanation. The investigator assesses each event, documents the rationale, and chooses "Possible" or "Probable" when uncertain.